**Which attach errors point at the bucket itself, and how do I clear them?**

Two Admin API codes do, for customer-owned storage under Enterprise Frontier Safeguards (EFS, in beta).

`storage_not_attachable` has two usual causes. Either the bucket isn't activated, or `external_storage_id` doesn't name an External Storage in your organization. An External Storage is Anthropic's record of your bucket, with an ID like `estrg_01SDCCSbTxrXDpWc1phhtcfK`. Activate the bucket or correct the ID, then resend. If the `message` gives some other reason, contact your Anthropic account team.

`storage_profile_mismatch` comes from a matching rule: the bucket and the workspace must have the same user profile, or both must have none. Read the `message` and do what it says.